**Limiting access and watching Claude during Cowork tasks**

Files holding sensitive information should stay out of what a user grants to Claude Cowork, and browser and web access should be confined to sources the user trusts. Users are also expected to watch what Claude does for anything suspicious and to report such behavior right away. These four habits address prompt injection, a risk that Cowork carries because it is agentic and has internet access.